**Q: CRM dialer plus call logging on Zoom Phone. What does the Zoom plugin for Claude say to use?**

It points to three skills: `phone`, `zoom-oauth` and `zoom-webhooks`. The `zoom-general` reference skill calls this use case Zoom Phone Smart Embed CRM Integration and describes it as building CRM dialer and call logging flows using Smart Embed plus Phone APIs. The linked file is `use-cases/zoom-phone-smart-embed-crm.md`. That mapping comes from the "Common Use Cases" table of `zoom-general`, which belongs to the partner-built Zoom plugin in Anthropic's knowledge-work-plugins GitHub repository.